# Worked example: piloting the remote Microsoft 365 connector on one device

Priya administers Claude Desktop on 3P and is testing the remote Microsoft 365 connector. In this arrangement the desktop app authenticates with an app registration that her organization made in its own Microsoft Entra tenant, and Anthropic's hosted connector service calls Microsoft Graph for whoever is signed in.

Her first sign-in attempt fails with `AADSTS50194` (multi-tenant required). That code means the configuration lacks the Tenant ID, so she adds it.

The second attempt fails with `AADSTS50011` (redirect mismatch). The error has two possible causes: a redirect URI that differs from `http://127.0.0.1/callback`, or a URI registered under the wrong platform. Her value matches exactly, but she had registered it under *Web*. She registers it under *Mobile and desktop applications*.

For the pilot she also wants Claude unable to send mail, create events, or upload SharePoint files from this device. Her `managedMcpServers` entry follows this form:

```json
{
  "name": "m365",
  "url": "https://microsoft365.mcp.claude.com/mcp",
  "transport": "http",
  "oauth": {
    "clientId": "APPLICATION_CLIENT_ID_FROM_STEP_2",
    "tenantId": "DIRECTORY_TENANT_ID",
    "scope": "api://07c030f6-5743-41b7-ba00-0a6e85f37c17/access_as_user offline_access"
  },
  "toolPolicy": {
    "outlook_send_mail": "blocked",
    "outlook_create_event": "blocked",
    "sharepoint_upload_file": "blocked"
  }
}
```

She fills `clientId` with her app registration's client ID and `tenantId` with the Directory (tenant) ID.

After signing in, she checks the result. The three tools are gone from Claude's session, and connector settings mark each one as blocked by her organization. Only those three write tools are blocked, and only on devices that carry this entry. The scopes approved in Entra have not changed, so she plans an Entra control to limit user accounts.